# Staff announcement template: Claude access is moving to approved networks

Subject: Use the office network or VPN for our Claude Enterprise organization

Our owners are turning on the IP allowlist for our Claude Enterprise organization. This beta feature limits the covered apps to specific IP ranges, which makes a stolen sign-in much harder for an attacker to use. It applies to all of us, owners included.

**What needs an approved network**

- Claude in a browser, the desktop apps, and the mobile apps
- Claude in Chrome, the Office add-ins, Cowork, and Remote Tools
- Claude Code, when you sign in with your Claude account

Connectors and artifacts inside these apps are included. The exception is an artifact that someone shared outside the organization. Claude Design, Claude in Slack, and Claude Academy aren't covered by the list.

**When you work remotely**

A phone on mobile data, a home Wi-Fi connection, or a laptop off the VPN is blocked until it connects through a listed network. You can still sign in, and any personal account or other organization you belong to keeps working.

**If you use Claude Code**

Outside the list, Claude Code reports a 403 API error reading `Your IP address isn't in this organization's allowed range.` Join a listed network before opening a ticket.

**If only some features fail at the office**

Tell IT when Claude in Chrome, Cowork, Remote Tools, or work across apps in the Office add-ins stops working while chat is fine. Those features connect through `bridge.claudeusercontent.com`. Should our proxy send that host out through a different address from `claude.ai` and `api.anthropic.com`, that address has to be on the list as well.